Why does the pre-upgrade backup of self-hosted Claude Managed Agents end up as an encrypted file? A dump of the database carries the complete session history unencrypted. On both Kubernetes and Docker Compose, you run `set -o pipefail` and then send `pg_dump -Fc` output directly to the `age` encryption tool, which uses your public backup key, `cma-backup.agepub`. This is the Docker Compose form, where `<old-version>` is the old release's number:

```bash
set -o pipefail
docker compose exec -T postgres sh -c 'pg_dump -U "$POSTGRES_USER" -d "$POSTGRES_DB" -Fc' \
 | age -r "$(cat cma-backup.agepub)" -o cma_server-<old-version>.dump.age
```